Voice mode, the spoken two-way conversation feature in the Claude apps, can run at a different effort level from the one you chose in text chat. An effort setting picked while typing is therefore not guaranteed to be the one in use once you start talking. If effort shows up in the model selector while voice mode is active, that is where you change it.